The `cma-with-repositories` script has to run before the worker in any sandbox image that you build yourself for self-hosted Claude Managed Agents. It clones the session's repositories, and the worker is the process that runs tools such as `bash`. The image is the second thing to inspect when a repository is missing. First search the session for a `session.error` event, which a failed clone produces, and fix the cause that it names. Turn to the image only when no such error exists.